One webhook handler can serve Zoom meetings, webinars and Video SDK sessions when it signs an RTMS connection, provided it picks the right identifier for the HMAC-SHA256 signature. Video SDK calls for `session_id`, while meetings and webinars share `meeting_uuid`; `webinar_uuid` is the wrong choice even for a webinar. The Zoom Plugin for Claude handles all three products with the fallback pattern `payload.meeting_uuid || payload.session_id`.